**Stopping calls ahead of the classifier**

An organization that wants certain tool calls refused before Claude Code's auto mode classifier evaluates them can rely on the order of the checks. The permissions system comes first, and the classifier follows as a second gate. A rule in the permissions system therefore catches Claude's matching calls at the earlier stage. The setting to use is `permissions.deny`, placed in managed settings.